Cutting manual work, communicating better with clients and innovating faster were the results that a large US accounting firm reported from putting AI into its audit, tax and consulting practices. The model it used was Claude, accessed through Amazon Bedrock. That firm is Armanino, ranked among the biggest accounting firms in the country, and its story appears as a Claude Platform customer case study published by Anthropic.